The Padlet connector for Claude separates recoverable deletions from irreversible ones, according to its Claude marketplace listing. Deleting a post or a section is a soft-delete, meaning a dedicated restore tool can bring it back. A small number of operations cannot be reversed: deleting comments, automations, or custom fields, and removing collaborators, invitations, or approved domains. These are annotated as destructive so that the assistant confirms with the user before proceeding.